Wen is a backend developer who keeps many local services and test tools running on her laptop. When she tries to sign in to her company's issue tracker from Claude Desktop, the attempt fails with an error saying a port is already in use, while her teammates connect without trouble.

Claude Desktop signs users in to a managed MCP server (one that an administrator added for the organization) through the browser, and receives the result through a loopback listener on the device. That listener uses the callback port, which is `53280` by default, as in the default redirect URI `http://127.0.0.1:53280/callback`. A port-in-use error means another process holds the callback port. Wen finds the process that is occupying the port, frees it, and then signs in to the server again.